**Q: The service-account JSON key worked great for our pilot team. Any reason not to push the same file to the whole company?**

There are two reasons, and that approach is not recommended for broad rollout of Claude Desktop on 3P. The key set through `inferenceVertexCredentialsFile` is a long-lived secret, and a copy has to sit on every device. Everyone also calls Google Cloud's Agent Platform (formerly Vertex AI) as the same shared service account, so Cloud Audit Logs show no per-user identity. A service-account key is the simplest way to start, which makes it a good fit for a proof of concept or a single team like your pilot. In-app Google sign-in and in-app Workforce Identity sign-in both give per-user audit identity and need nothing installed per device.